Cutting a walnut slab is a one-way step, and a furniture workshop's agent can order that cut. The developer worries about starting the router for a request that was already answered.

Track the finished calls. In a Python client for a Claude Managed Agents session created with async tools (`async_tools={"type": "enabled"}`), keep a `closed` set of call IDs that have a result, filled from four event types:

```python
def note_result(event) -> None:
    if event.type == "user.custom_tool_result":
        closed.add(event.custom_tool_use_id)
    elif event.type in ("agent.tool_result", "user.tool_result"):
        closed.add(event.tool_use_id)
    elif event.type == "agent.mcp_tool_result":
        closed.add(event.mcp_tool_use_id)
```

Check it three times. When a tool-use event arrives, act only if `event.id not in closed`. When the server echoes a `user.tool_confirmation`, start the tool only if `call.id not in closed`. Inside the workshop's own tool code, look once more right before the irreversible step. An in-memory set is lost on restart, so keep a durable record for tools unsafe to repeat.